**Q: In an NVIDIA OpenShell sandbox, I assume paths I leave out of the policy are just read-only, and that I can add one while the sandbox runs. Correct?**

Neither assumption holds. The `filesystem_policy` part of an OpenShell policy lists the paths a process in the sandbox can open, and a path missing from that list cannot be read at all. In the OpenShell demo for Claude Managed Agents in anthropics/claude-quickstarts, even this command fails inside the sandbox:

```sh
ls /
```

File rules are also fixed once a sandbox has started. If you change which paths `policy.yaml` lists, the change needs a new sandbox.